Impatient to unlock safeguards for an internal Claude onboarding guide, a developer at a blood-bank network considers marking the company's long-standing organization as free of patient data. The company has both a Business Associate Agreement (BAA) and Legacy Zero Data Retention (ZDR).

With that combination, the current organization might already hold protected health information (PHI), so the no-PHI record used for Enterprise Frontier Safeguards (EFS, in beta on Claude Platform) must stay off it. That record is what Anthropic keeps after an organization is confirmed as not processing PHI. Three actions are to be avoided for the current organization:

- answering **No** to its PHI question
- linking it from another organization
- requesting the record

EFS goes in a new organization, discussed with the Anthropic account team before the terms are accepted.